A developer maintaining a live coding-tutor plugin writes Java tests that drop each required field from a Claude request in turn, expecting every case to behave alike. The results differ by field, and by whether the call streams.

He is using `JsonMissing.of()`, the Anthropic Java SDK's marker for forcibly omitting a required parameter, as in `.messages(JsonMissing.of())`. It works for only some required parameters. On a Messages request the rules are:

- With `model` omitted, `create()` and `createStreaming()` both throw an exception.
- With `maxTokens` omitted, both methods throw as well.
- With `messages` omitted, `createStreaming()` throws, while `create()` gets an error from the API.

His tests should therefore treat the non-streaming call without `messages` as the case that exercises an API error, and expect an exception from the method in the other combinations.